Exporting telemetry, signing people in through single sign-on, and relying on an outside service for secrets or keys each give a self-hosted Claude Managed Agents server more hosts to contact. These connections exist only if you configure them. They go, in that order, to an OpenTelemetry collector, to the identity providers that you list, and to a secret manager or key management service along with whatever services issue the server's credential for it. Any other service that you set the server up to call joins them.